The MCP tunnel releases page is where an operator gets the values for verifying a Claude Enterprise MCP tunnel release. It supplies the chart version and three digests, one each for the Helm chart, the `tunnel-gateway` image and the `tunnel-client` image. Every digest starts with `sha256:`. The registry is the wrong place to copy them from, because older signed releases pass the signature check as well. If the signing identity changes, the releases page gives the new value for cosign's `--certificate-identity-regexp` option.